Turning an approved content brief into a finished marketing campaign involves a posting calendar, social graphics, captions, email copy and social posts staged for sending. In Anthropic's small-business plugin, found in the anthropics/knowledge-work-plugins repository on GitHub, one skill carries all of that from start to finish, using Canva for the social designs and HubSpot for the staged social sends, and requiring the owner's explicit approval at each step. That skill is named canva-creator.